A friend keeps mentioning a Claude Code command to Joel, a backend developer whose company reaches Claude through Amazon Bedrock. When Joel tried it months ago it wasn't available, and he assumed that his cloud provider ruled it out.

The command is `/radio`, and its availability widened. Claude Code 2.1.251 (August 28, 2026) made `/radio` available on Bedrock, Vertex AI, Foundry, and Claude Platform on AWS. The release also made it available when telemetry is disabled, so a session with telemetry off was no longer excluded.

Joel first checks his install:

```
claude --version
```

With 2.1.251 or later, he starts a session on Bedrock as usual and types `/radio`. His colleagues on Vertex AI, Foundry, or Claude Platform on AWS, and those who run with telemetry disabled, can do the same.